A Claude Enterprise organization, the kind used for Claude apps such as claude.ai, contains members, chats, projects, and files. A Claude Console organization, the kind used for building with the Claude API, has different contents: members, service accounts (identities for programs), Developer API keys (keys that call Claude), and workspaces. Members appear in both kinds.